**Q: What's the order of work for getting an existing MCP tunnel running on one more Kubernetes cluster?**

For a Claude Enterprise MCP tunnel, you deploy the Helm chart to the new cluster in three steps:

1. Meet the Helm prerequisites. These include an IP allowlist entry for the new cluster and its outbound connections.
2. Choose `gateway.replicaCount` for each cluster, keeping the total across all installs to three tunnel clients or fewer, one for each pod or host.
3. Start in a new directory and go through the Helm setup from beginning to end, using the count you chose.

The Helm setup instructions mark every step that differs when the install is for a tunnel that already exists, so watch for those marks as you go.